# Which Claude Language Control Do You Need?

Language shows up in three places when you use Claude: the interface, typed chat, and voice mode. Each works differently, so start from the result you want.

**You want the app itself to appear in another language.** Change the display language. The Claude web and desktop applications are offered in several languages, and you select one by clicking the profile icon at the lower left, opening "Language", and choosing from the list.

**You want Claude to answer your messages in another language.** No setting is required. Write in that language and Claude converses in it. This stays true after you have changed your language settings: with the interface in French, a message typed in Korean gets a Korean conversation.

**You want Claude to speak and listen in another language.** Use the voice mode language. Voice mode is the feature in which Claude hears you and replies aloud, and its language is kept apart from the display language. The path is Settings > General, then Voice > Language.

| Goal | What to do |
|---|---|
| Interface language on web or desktop | Profile icon (lower left) > "Language" |
| Chat language | Type in the language you want |
| Spoken language in voice mode | Settings > General, then Voice > Language |